An interface that shows Claude's progress updates without reasoning text can ask the Claude Messages API to fill only the progress update blocks, which get summary text, while reasoning blocks come back empty. Send the beta header `thinking-display-updates-2026-08-18` and set `display` to `"updates"` in the `thinking` field. By comparison, `"summarized"` puts summary text in both block kinds with nothing to tell them apart.